**Q: Why does `$model->id` not work inside my loop over `$client->models->list()`? PHP, Claude API, and I'm fairly green with pagination.**

Your loop variable holds a page, not a model. List calls in the Claude API PHP SDK return a page (one batch of results), and `foreach` directly over that object yields pages instead of items. Call one of two methods first.

`pagingEachItem()` fetches every item:

```php
foreach ($client->models->list()->pagingEachItem() as $model) {
    echo $model->id, "\n";
}
```

`getItems()` gives only the items on the current page:

```php
foreach ($client->models->list()->getItems() as $model) {
    echo $model->id, "\n";
}
```

Use the first form for the complete list of models and the second when the current page is enough.